Building a setlist-licensing checker for a concert promoter, a developer keeps a home-made table that maps each pending rights lookup to the worker that asked, so that replies can be addressed to the right one. The table is a steady supply of bugs.

It isn't needed for replies. In Claude Managed Agents (beta), the workers are threads of a dynamic workflow run, and their tool calls appear on the primary thread's stream, the session-level event stream. Answer a call with its `tool_use_id` or `custom_tool_use_id` alone.

If the logs should show who asked, read the tool-use event's `session_thread_id`, which names the run's thread that made the call.

Answer promptly. When the run finishes with that thread or ends, a call still waiting on you is void, and the server can refuse a later tool result with a 400.